Ingesting data from Snowflake, BigQuery, DynamoDB, or Amazon Redshift is one of the tasks that a plugin in the Claude marketplace says it covers. The same listing extends ingestion to JDBC (Java Database Connectivity) databases and names Oracle, SQL Server, PostgreSQL, MySQL, and RDS in that category. Someone looking for this coverage will find it described under the AWS Data Analytics plugin.